**Removing an end customer's user profile when a workspace is tied to it**

To delete an end customer's user profile on Claude Platform, first check whether a workspace has that profile attached through its `user_profile_id` setting. User profiles are the records Anthropic uses to attribute API requests to individual end customers. An attached profile can be deleted only after its workspace has been archived. Because there is no way to reverse archiving, deleting such a profile means permanently giving up the workspace as an active one.